**Q: contenta-video: right thing for converting a clip to VP9, or making it fit for WhatsApp?**

Yes, both requests match its stated purpose. contenta-video is one of the components included in the VideoRecompress Studio plugin in the Claude marketplace, and it compresses and re-encodes video with the VideoRecompress Studio CLI (`videorecompress`). Its description says to use it when a user asks to shrink videos, when a user wants them converted to H.265/HEVC, AV1 or VP9 (three video compression formats, where H.265 and HEVC are two names for the same one), or when a user wants videos prepared for WhatsApp. A VP9 conversion falls under the second case, and getting a clip ready for WhatsApp falls under the third.